**Tracing who produced the workbook**

An operations analyst supports a deal team that receives spreadsheets from an agent. When a banker asks which component could have created or altered the file, she needs a definite answer.

Only one candidate exists in the Model Builder managed-agent template, part of Anthropic's anthropics/financial-services repository. The `builder` leaf worker is the Write-holder, meaning the single worker that holds the `Write` tool. Its full tool list is `Read`, `Write`, `Edit` and sandboxed `Bash`. It has no connectors, so the CapIQ and Daloopa connections sit elsewhere, with `data-puller`. The model that `builder` produces goes to `./out/model.xlsx`.

Artifact isolation is one stated aim of splitting the work among workers. The other two, `data-puller` and `auditor`, have just `Read` and `Grep`.